**I've built planning models in Abacum for years. Which tools in the Claude plugin deal with models, scenarios and variance, and is there anything for spaces?**

Five tools on the Abacum plugin's Claude marketplace listing cover planning and analysis: `abacum_get_models`, `abacum_get_model_logic`, `abacum_get_scenarios`, `abacum_get_variables` and `abacum_get_variance_analysis`. Their names line up with what the listing describes, which includes comparing scenarios, seeing the variance behind what moved, and access to the model logic behind every number.

Three more tools refer to spaces and the tables in them: `abacum_list_spaces`, `abacum_list_space_tables` and `abacum_get_space_table`. These eight tools are part of the 24 that the listing shows, and Claude can only reach what your Abacum user can see.